A Windows user opens the Claude pane in Office and finds no past chats, no uploaded skills, and nothing under Instructions in Settings (or under Writing style in Outlook). A sign-in prompt or the first-run screens may reappear as well. These symptoms in Claude for M365 point to Office having loaded the add-in on a fresh storage folder, which can follow Microsoft 365 Version 2608 and 2609, the Windows updates of September and October 2026. It can recur with later updates, and Anthropic and Microsoft are working on it.